Owen, who builds tools for a publishing house, is designing a status screen for workflow runs on Claude Managed Agents. He wants to show the stages a run plans to go through and a final label for how it ended.

Two types in the beta Managed Agents API cover this. `BetaManagedAgentsWorkflowRunPhase` is a phase that a workflow run's plan declares, which gives Owen the stages for his screen. `BetaManagedAgentsWorkflowRunResult` describes how a workflow run ended and has three variants:

```
BetaManagedAgentsWorkflowRunResultCompleted
BetaManagedAgentsWorkflowRunResultErrorObject
BetaManagedAgentsWorkflowRunResultStopped
```

That means three end labels: Completed, Error and Stopped. Owen keeps Stopped separate from Error in his design, because the API treats them as distinct results, and he notes that the error variant's name ends in `ErrorObject` when he writes his type checks.